**Now that the Claude Agent SDK can return schema-validated JSON, shouldn't I switch every agent over? Prose seems strictly worse.**

Prose still wins in some cases, so decide by who or what consumes the output. For human review, prose is the better format: a nuanced 200-word briefing doesn't compress into five fields. For automation, JSON is better. If the agent's result feeds a pipeline, you want structure, and the Claude Agent SDK's structured outputs feature provides it by validating the model's JSON against a schema you define. An account briefing that a person will read fits prose, while the same briefing headed for a CRM integration fits JSON.